**Why did neither of my alert hooks fire while a remote session sat stalled?**

*I've got `Notification` and `Stop` hooks on the SSH host and both tested fine. Last night Claude Desktop was disconnected, the turn stalled on a tool our configuration sets to `ask`, and I heard nothing. Bug?*

That is expected behavior. In a Claude Desktop SSH remote session, some tool calls need an answer from Claude Desktop itself, such as a tool that `builtinToolPolicy` sets to `ask` by its bare name. The `Notification` hook doesn't run for a call that is waiting for Claude Desktop's own check. Each such wait also delays the `Stop` hook, by up to a week for a tool set to `ask` (the call waits 10 minutes before Claude Desktop 6.6395.0). If a task depends on such calls, keep the device awake and connected.